Claude Managed Agents is purpose-built for Claude, according to Anthropic, and supports two styles of work. In the first, a developer defines outcomes and success criteria, and Claude self-evaluates and iterates until it gets there. Anthropic's April 8, 2026 announcement listed this feature as a research preview with access by request. In the second, the developer uses a traditional prompt-and-response workflow, which Anthropic offers for cases that call for tighter control.